Cloud IAM, the provider's identity and access control, governs workspace access on two platforms that run Claude, and it works at a different level on each. With Claude Platform on AWS, an IAM policy can name one workspace and grant or deny access to it. With Claude Models on Google Cloud (Anthropic managed), an IAM role reaches every workspace in the Google Cloud project. As a result, several workspaces within one Google Cloud project place no limit on who reads, uses or manages their resources.